# Change review: adding usage reports to a Claude Enterprise admin job

**Proposed change.** A nightly job lists the members of a Claude Enterprise organization, using an Enterprise Admin API key that holds the `read:members` scope. It sends the key in this header:

```
Authorization: Bearer <credential>
```

The job will now also report usage, which needs `read:analytics`. The author's plan reads: "Add `read:analytics` to the current key. If that fails, delete it and make another."

**Comment 1: the first option doesn't exist.** Scopes, the permissions on an Enterprise Admin API key, are chosen when the key is created in claude.ai, and none can be added later. This job needs a replacement key with both `read:members` and `read:analytics`. Get access to the Claude Enterprise Analytics API before creating it.

**Comment 2: who creates it.** The replacement follows the normal steps for a Claude Enterprise organization: **Create key** in claude.ai, a name, then the scopes. The primary owner has to do this, since an organization owner can select only Compliance API scopes. The secret starts with `sk-ant-api01-` and is shown in full only once, so store it in the secrets manager right away.

**Comment 3: add a verification step.** After creation, swap the new secret into the job and confirm that both the member calls and the usage calls succeed. A `403 Forbidden` response can mean a missing scope, and its message names the scopes that the endpoint accepts.

**Comment 4: move deletion to the end.** The fallback removes the old key before a working successor exists. Delete it only once the check in comment 3 passes. To do so, sign in to claude.ai and open **Organization settings** > **API** (https://claude.ai/admin-settings/api-access).

**Status:** changes requested.